**We gave one RBAC Group its own installation setting for a Plugin in Claude Enterprise, and now we want to undo it. What setting do the people in that group end up with afterward?**

Once the group's own setting is gone, its members fall back to the Plugin's organization-wide setting or to the settings of the other groups they belong to. You make the change with the Remove Plugin Installation Setting endpoint of the Claude Plugins API, passing the group's ID, which is prefixed `rbac_group_`, as the target:

```
DELETE /v1/organizations/plugins/{plugin_id}/installation_settings/{target}
```

The call removes that one group's setting for that one organization-owned Plugin. If the group held no setting of its own for the Plugin, the endpoint answers 404.